**Q: I'm new to this story. What does Stripe actually do, and who inside the company was responsible for bringing in Claude Code?**

Stripe builds financial infrastructure for the internet and powers payments for millions of businesses worldwide, as Anthropic's customer case study on the company describes it. The Claude Code rollout was run by Stripe's developer infrastructure team, which Scott MacVicar leads. That team's stated job is to ensure Stripe engineers have the most productive experience of their careers, and it does this through tooling and platform capabilities. For Claude Code, the team handled secure deployment, internal distribution to engineers' machines, and teaching engineers how to work with AI coding assistants.